Every week, the person behind a Claude-powered meeting-notes summarizer reads the failed cases, edits the prompt, and reports the score on those same cases. The number keeps climbing, and she wants to know whether she can believe it.

The hill-climbing workflow (`/claude-api hillclimb`), which repeatedly runs an eval, studies failures and changes the app, defaults to a train/test split for this reason. *Train* holds the cases whose transcripts are read each round by the analyzer, the part of the loop that proposes changes. *Test* is every remaining case. Both sets are scored every round, but the analyzer never opens a test transcript. An analyzer will, by design, fix the particular cases it sees, so the test score decides which round wins and serves as the headline number that she reports.